Late on a Friday, the sole infrastructure engineer at a hotel-booking startup finds that the private key for a Claude Enterprise MCP tunnel may have leaked. He has cluster access and intends to handle everything himself.

The compromise response is started by two people together. One is an Owner, meaning someone with the Owner or Primary Owner role. That person begins by archiving the tunnel and performs every step assigned to the Owner. The other is the engineer who runs the tunnel stack. He begins by saving the logs, takes the remaining steps, and runs the commands in each cluster and host.

There is a gate after the logs are saved: the engineer continues only for a tunnel that has been archived. The check of each tunnel is the single exception to that gate. So the startup's engineer calls an Owner, saves the logs, and waits for word of the archive before stopping anything.